Two steps separate a Claude C# SDK response from usable JSON when the request carried a raw schema for structured outputs, the feature that holds Claude's answer to a JSON schema. First, find the first text block among the content blocks that `client.Messages.Create(...)` returned. Second, deserialize that block's text. The lookup is a LINQ chain over `response.Content` ending in `OfType<TextBlock>().FirstOrDefault()`, and the parsing is done by `JsonSerializer.Deserialize<JsonElement>`.

```csharp
var first = response.Content.Select(block => block.Value).OfType<TextBlock>().FirstOrDefault();

if (first is { } textBlock)
{
    Console.WriteLine(JsonSerializer.Deserialize<JsonElement>(textBlock.Text));
}
```